**Question:** New to all this. I want to write an app that calls Claude, and I already have Claude Code installed. Does it come with anything meant for that job?

**Answer:** It does: the `/claude-api` skill. Claude Code 2.1.69, released March 5, 2026, added this skill specifically for building applications with the Claude API and the Anthropic SDK, which matches what you describe. Since it first appeared in that version, an older install won't have it. Check yours with:

```
claude --version
```

If the number is 2.1.69 or later, your version dates from after `/claude-api` was added.